CMEK is short for customer-managed encryption key. It is an Anthropic feature in which an organization provisions an encryption key of its own and Anthropic then uses that key to encrypt certain data in Claude, for example a team's chats, projects, and files. The key is created in the organization's AWS KMS, Google Cloud KMS, or Azure Key Vault. Eligible organizations on Enterprise plans and on the Claude Platform can use CMEK, and turning it on is optional.